**pwc-mcp in the Papers with Code plugin: can it surface trending research, or only search?**

It does both. pwc-mcp is one of the two components of the Papers with Code plugin for Claude, and it provides Papers With Code MCP tools. Discovering recent and trending research is one of the listed uses, next to searching for AI/ML papers and reading them. The same tools cover finding related work and paper lineage, and browsing tasks, methods, conferences and organizations. A researcher could use pwc-mcp to see what is trending, read one of those papers, and then look up its related work and lineage.